**Finding video limits and support in the Zoom Video SDK for Web**

How many videos can be rendered, and at what top quality? In the Zoom Video SDK for Web, the count is a number from `getMaxRenderableVideos()`, and the ceiling is a `VideoQuality` value from `getVideoMaxQuality()`. Yes-or-no questions have their own boolean checks. HD support comes from `isSupportHDVideo()`, multi-video support from `isSupportMultipleVideos()`, virtual background support from `isSupportVirtualBackground()`, and the current capture state from `isCapturingVideo()`. Every one of them is called on the `Stream` media object.

```typescript
const multi = stream.isSupportMultipleVideos();
const background = stream.isSupportVirtualBackground();
const capturing = stream.isCapturingVideo();
```